A Claude API Workspace can be tied to one user profile so that inference requests are rejected when they omit the profile or name another one. The tie lasts: it can't be undone or switched to a different profile, and repeating the same ID has no effect. The profile itself remains undeletable until all Workspaces holding it have been archived. The attachment is made by sending `user_profile_id` to Update Workspace, `POST /v1/organizations/workspaces/{workspace_id}`.